**Why `instructions` needs different parsing in a Claude Tag channel response**

Code that walks the per-setting entries after a Claude Tag channel update meets two shapes. For `enabled`, `environment_id`, `guest_policy`, `model` and `reply_mode`, the example entry is one object with `slack_channel_id` and `type`. For `instructions`, it is an array of those objects:

```json
"instructions": [
  {
    "slack_channel_id": "slack_channel_id",
    "type": "slack_channel"
  }
],
"model": {
  "slack_channel_id": "slack_channel_id",
  "type": "slack_channel"
}
```

These entries belong to the `sources` object returned by the Claude API's beta Update Slack Channel endpoint.